Noor builds a booking site for a chain of yoga studios. Her app parses `DATABASE_URL` at startup to find the host and database name. Her workaround has been a second, hand-edited copy of the variable with the password blanked out, which she exports before letting Claude run anything.

Claude Code can do that editing itself through `sandbox.credentials.envVars`:

```json
{
  "sandbox": {
    "credentials": {
      "envVars": [
        {
          "name": "DATABASE_URL",
          "mode": "mask",
          "extract": "://[^:]+:([^@]+)@",
          "onExtractNoMatch": "deny"
        }
      ]
    }
  }
}
```

The `extract` pattern's capturing group selects the password, so only that part is masked for sandboxed commands and the connection string stays parseable. `"onExtractNoMatch": "deny"` unsets the variable if the pattern matches nothing. The entry goes in user or managed settings, since project and local files lose `mask` entries. Substituting the real value happens only through the sandbox proxy, which needs `sandbox.network.tlsTerminate`.